**Claude committed my changes in Claude Code and I saw nothing from the security-guidance plugin's commit review. Shouldn't it at least say "all clear"?**

Silence is normal here. The plugin has two model-backed reviews: one at the end of each turn, covering the diff of what that turn changed, and a deeper one when Claude runs `git commit` or `git push` through its Bash tool. If the commit review only finds what the end-of-turn review already reported, Claude is not re-prompted with those duplicates. A clean commit therefore produces no visible output from the commit layer.

Quiet can have other causes too. Commits you run from your own shell are never reviewed, and commit and push reviews are capped at 20 per rolling hour.